While preparing a lesson on automated review for his bootcamp students, Rafael needs to explain how a tool can express the difference between a hunch and a sure finding. He wants a concrete scale to put on a slide.

Anthropic's Code Review Plugin gives every issue its agents find a confidence score from 0 to 100, with five described points:

| Score | Confidence | Meaning |
|---|---|---|
| 0 | Not confident | False positive |
| 25 | Somewhat confident | Might be real |
| 50 | Moderately confident | Real but minor |
| 75 | Highly confident | Real and important |
| 100 | Absolutely certain | Definitely real |

A false positive is a flagged issue that is not real. Rafael notes for his class that the descriptions at 50 and 75 cover importance as well as certainty, and that `/code-review` reports only issues scoring 80 or higher.